**Q: Can I migrate Claude Desktop to the Enterprise Admin Console with plugins and skills disabled, then enable them afterward to bring everyone's items in?**

That won't work. With automatic import on, Claude Desktop leaves out uploaded plugins, saved skills, or scheduled tasks when you've turned the matching feature off. Optional plugins that your organization doesn't offer yet are left out as well. Changing these settings after the migration doesn't bring the skipped items over.

Before users sign in, open **Organization settings > Desktop 3P**, make sure the features you want are on, and add your marketplaces on the **Plugins** page. If your users have designs or slide decks, turn on Design and Slides too.